Running `/big-bets`, the Claude Code command that finds and ranks high-value jobs, first opens a dialog. That dialog tells you if the run uploads your repository. Once you confirm, Claude Code starts a cloud session, which is a session on cloud infrastructure, in auto mode. Most runs finish within an hour. `/big-bets` is a public beta offered on some plans, needs auto mode access, and isn't available to organizations with the HIPAA configuration.